**Java logs a warning once about refusal fallback, yet requests succeed. Safe to ignore?**

If you aren't passing a `BetaFallbackState`, that explains a single warning, and it points to a behavior you may not want. The client-side refusal fallback middleware (beta) in the Claude SDKs uses the state to hold the position of the fallback entry that took over. With no state, every request starts at the model that you requested, even if that model refused the previous turn.

All SDKs with the middleware log one warning about a missing state, except Go, so silence in Go doesn't confirm that a state was passed. In Java, create one per conversation with `BetaFallbackState.create()` and pass it with `RequestOptions.builder().fallbackState(state)`.